**Q: New to MCP here. If I want async behavior for tools, resources and prompts, do I have to learn a different status-checking pattern for each?**

Under the design in SEP-1686 (Tasks, created 2025-10-20), one pattern covers them all. A single set of task management methods, `tasks/get` for a task's state and `tasks/result` for its result, works uniformly across every request type. The proposal deliberately avoided defining one async pattern for tools, another for resources and a third for prompts. Its stated reasons were to remove the need for separate task implementations per request type, to reduce cognitive load for implementers, and to give applications a consistent experience.

SEP-1686 records the experimental tasks feature of the `2025-11-25` Model Context Protocol specification as it was accepted. Changes made after finalization aren't in it, so check method details against the current specification.